**My identity provider listens on port 8443 internally. After I route it through our Claude Enterprise MCP tunnel, what URL does Claude use, and does someone have to create a connector for it?**

No connector is needed for that route, and the port doesn't appear in the URL. The tunnel hostname is the route's name plus the tunnel domain, which you'll find on the tunnel's page in claude.ai. Take this route:

```yaml
routes:
  auth: https://sso.example.corp:8443
```

With a tunnel domain of `abc123.tunnel.anthropic.com`, the resulting URL is `https://auth.abc123.tunnel.anthropic.com`.

This route to the authorization server is required whichever OAuth method you use, whether that's **Tunnel OAuth configuration** (URLs held in a connector setting) or **split metadata** (a tunnel hostname for Claude listed in the metadata documents).